Bain & Company's teams work with five Claude products: Claude.ai, Claude Cowork, Claude Code, Claude for Excel, and Claude for Microsoft 365. According to the August 25, 2026 announcement of Bain's partnership with Anthropic, the teams use them to build and test complex models, conduct research, pressure-test inputs and assumptions, and explore multiple business scenarios.